Priya is a product manager who is comfortable in a terminal but has never written an API request. She wants answers about errors, tests and AI spending from her company's PostHog account without asking an engineer to script each query.

The PostHog plugin for Claude Code fits her situation because it works through natural language. According to its marketplace listing, the plugin gives access to 27+ PostHog tools. The listing names five areas for those tools: querying insights, managing feature flags, running A/B experiments, tracking errors and analyzing LLM costs. The user states the request in ordinary words, and Claude handles the API calls.

After installing with `claude plugin install posthog` and authenticating via OAuth through `/mcp`, Priya can ask "What are my top errors this week?" and leave the API calls to Claude.